Holding only an access token for an MCP server, with no way to refresh it, still lets you build an `mcp_oauth` vault credential in Claude Managed Agents (beta):

```json
{
  "display_name": "Notion (workspace-foo)",
  "auth": {
    "type": "mcp_oauth",
    "mcp_server_url": "https://mcp.notion.com/mcp",
    "access_token": "<current access token>",
    "expires_at": "2026-04-02T14:00:00Z"
  }
}
```

The agent keeps access until the token's expiry and loses it from that point. Automatic renewal requires a `token_endpoint` to which Anthropic can post the `refresh_token` grant, and that field belongs to the part left out above: the `refresh` block.